**My teammate says Anthropic switched on a new Claude Code feature today, and she's already using it. I haven't reinstalled or upgraded anything in a while, and when I launched just now it wasn't there. Why her and not me?**

One explanation is that you're in your first session since the change. Claude Code gets some features through feature flags that it fetches from Anthropic, and a feature controlled this way can be missing in your first session after Anthropic turns it on. The same gap can occur after an install or an upgrade.

When your session fetches the flags, Claude Code saves them on your machine, and the feature is there the next time you start it on that machine. Variables such as `DISABLE_TELEMETRY` or `DO_NOT_TRACK` can turn that fetch off.